# The shape of `ResultMessage` in the Python Agent SDK

In the Python Agent SDK (`claude-agent-sdk`), `ResultMessage` is the final result message. It is a dataclass that reports how a conversation ended, along with cost and usage. Six fields have no default and are always set: `subtype`, `duration_ms`, `duration_api_ms`, `is_error`, `num_turns` and `session_id`. The other thirteen default to `None`: `stop_reason`, `total_cost_usd`, `usage`, `result`, `structured_output`, `model_usage`, `permission_denials`, `deferred_tool_use`, `errors`, `api_error_status`, `uuid`, `terminal_reason` and `origin`.

Read `subtype` first, because it decides which other fields hold data. It takes one of five values:

- `"success"`
- `"error_during_execution"`
- `"error_max_turns"`
- `"error_max_budget_usd"`
- `"error_max_structured_output_retries"`

One flat class serves all five variants, so any field that doesn't apply to the returned subtype is `None`. On `"success"`, `result` holds the text of the final assistant message, and `api_error_status` holds the HTTP status code if an API error ended the turn (`None` otherwise). On the four `error_*` subtypes, both of those are `None`, and `errors` carries loop-level strings such as the max-turns message. `errors` is never populated on `"success"`.

Two dicts report tokens, with different scopes. `usage` counts only the main agent loop, under the keys `input_tokens`, `output_tokens`, `cache_creation_input_tokens` and `cache_read_input_tokens` when present. It omits subagents and other nested or auxiliary model calls, and in streaming input mode its values are per-turn. `model_usage` maps each model name to that model's usage and includes every call through the query pipeline: the main loop, subagents, and internal calls such as compaction and Workflow agents. It is the better choice for token and cost accounting. It still leaves out some helper calls outside the pipeline, such as token-counting requests, and it is an estimate rather than authoritative billing.